**Q: We may move some Ubuntu machines between the regular Claude Desktop package and the offline one. Do we have to uninstall first, and will people lose their chats?**

No on both counts. On Linux, the standard and offline packages of Claude Desktop on third-party (3P) can each be installed over the other. Every user's conversations and settings stay in `~/.config/Claude-3p`.

Each direction has its own conditions. Going from standard to offline, pick an offline version that is the same as the installed one or newer, and remove Anthropic's apt repository afterward. Going from offline to standard, remove your own apt source if the device has one, add Anthropic's apt repository, and confirm the change if `apt` lists it as a downgrade.